Between 100 and 200 damped iterations are what a concept-map playground runs to lay out its nodes without manual dragging. Two forces are at work: attraction along edges and repulsion between all pairs of nodes. This simple spring simulation is the force-directed auto-layout given among the canvas rendering patterns in the concept-map template, a file of the playground skill in Anthropic's Playground plugin.